**Is image-first a hard rule?**

*A code reviewer blocked my PR because one prompt for claude-opus-5-6 puts instructions ahead of the photo. They say text before an image isn't allowed. True?*

It's allowed. Image-then-text is the preferred structure for Claude vision on supported models such as claude-opus-5-6, not a requirement. Claude works best when images come before text, much as placing long documents before the query improves results in text prompts. Images placed after text, or interpolated with text, still perform well.

If nothing in your use case depends on the current order, move the `image` block ahead of the `text` block in the message's `content` list. If the instructions have to lead, the prompt can stay as it is.